**Q: What happens if I start Step 3 of the clinical-trial-protocol skill before Step 2 has finished?**

It stops with an error. In the clinical-trial-protocol skill from Anthropic's anthropics/healthcare repository, Step 3 tells Claude to read `waypoints/02_protocol_metadata.json` and confirm two things: that `step_2_status` is "completed", and that the Step 2 output file `waypoints/02_protocol_foundation.md` exists. When Step 2 is not completed, Claude is told to show an error and exit. The message opens with these lines:

```
Error: Step 2 must be completed before Step 3.
Step 2 status: [current status]
```

It goes on to ask the user to complete Step 2 first. If Step 2 is completed, Claude moves on to reading the protocol template and shared guidance.